Spend that yields no completed task is easy to miss when only token totals are examined. On the Claude API, one such case is a declined request, because some refusals are billed. To size it, check what share of responses finish that way; if the share is meaningful, give it its own line in the cost profile. The responses to count are those ending with `stop_reason: "refusal"`.